**Letting long conversations between Claude Code sessions through**

When your Claude Code sessions message each other at length, in bursts or with repeats, you may want that traffic allowed. Claude Code 2.1.361 (January 6, 2027) introduced two controls. To let such messages between your sessions pass, use the `crossSessionLoopGuard` setting or its `/config` option. For a cloud environment, the limit on long exchanges between sessions is changed with `CLAUDE_CODE_CROSS_SESSION_LOOP_GUARD`.